Kenji maintains a gardening planner for iPad. Having seen the few-second device check on first use, he starts sketching his own login cache so users won't sit through it again whenever a token runs out.

He can drop that plan. With `.appAttest` authentication, Claude for Foundation Models (the beta Swift package that brings Claude to Apple's Foundation Models framework on the OS 27 betas) attests the device with Apple once per install. After the first run, requests reuse a cached short-lived token from the Keychain. Renewing an expired token costs only a local Secure Enclave signature and one short round trip, or two round trips after an app relaunch. Renewal never repeats the attestation.

These credentials are device-bound and never sync or back up, so Kenji should not expect them to follow a user onto another device. App Attest itself requires a physical device.